Nadia, a platform engineer, knows that several developers uploaded their own plugins to Claude Desktop on the company's cloud provider, some with hooks. She hopes the move to Claude Enterprise will vet those plugins and reset them, and she expects shell commands in Code sessions to remain sandboxed.

The migration does not scan the plugins it brings over. Skills and plugins arrive switched on or off exactly as they were, and their hooks and tool permissions come with them. If Nadia wants them reviewed, she can't count on the migration for it.

The command sandbox in Code sessions has a condition too. In Claude Enterprise it stays on only where the policy or profile itself sets `allowedWorkspaceFolders`, the list of folders Claude may use. That same list decides which folders tasks keep, so Nadia should check it before the configuration change.